Splitting a large pull request into smaller ones is the suggestion offered when `/code-review` runs slowly. Slowness on big changes is described as expected, since 4 independent agents work in parallel to make the review thorough. This troubleshooting advice, listed under "Review takes too long", comes from the README of Anthropic's Code Review Plugin.